**Q: After a database restore last month, a few sessions vanished, though their `/workspace` volumes are still in the cluster. Can I rescue those files after upgrading? Self-hosted Claude Managed Agents 0.16.0, Kubernetes.**

Don't wait. On Kubernetes, an upgrade from 0.16.0 or earlier can permanently delete the `/workspace` volumes of two kinds of sessions: those that were deleted, and those that were lost in a restore. Yours are the second kind.

Copy any files that you need while the old release still runs, before you switch to 0.20.0. Include volumes from deleted sessions in that pass, since they face the same permanent deletion.